**The "where are the weak links" prompt in Claude**

The question "where are the weak links" changes what Claude draws when asked in chat for a theory of change, the causal chain from a program's inputs to its impact. With that phrase in the prompt, Claude focuses on the arrows between the boxes and makes them clickable, with an assumption under each one. A plain "draw my theory of change" tends to produce only a static diagram of boxes, without the stress-test.